Fatima looks after an internal tools repository whose packages quietly fall behind. She would like a recurring check that files a ticket when something is stale.

Agent mode in Claude Code Action (anthropics/claude-code-action), also called Automation Mode, is streamlined for automation and is meant for automated PR reviews, scheduled tasks and workflow automation. The project's own example matches her case, passing the API key and a `prompt`:

```yaml
- uses: anthropics/claude-code-action@v1
  with:
    anthropic_api_key: ${{ secrets.ANTHROPIC_API_KEY }}
    prompt: |
      Check for outdated dependencies and create an issue if any are found.
    # Automatically runs in agent mode when prompt is provided
```

The presence of `prompt` is what selects agent mode, so the step executes without anyone mentioning @claude. The example sits in the experimental features page, which describes such features as unstable, not supported for production use, and subject to change or removal at any time.